**Our gateway keeps only the `anthropic-beta` values it knows about. Good enough for models to keep their earlier thinking?**

No, a filtered header falls short. For models on a self-hosted Claude Managed Agents server to keep their earlier thinking through a gateway, the gateway must forward two things in Claude API requests: the whole `anthropic-beta` header and the `thinking.block_binding` request field.

With the `gateway` provider and `format: anthropic-messages`, there's also a server setting, and the order matters. First check that the gateway forwards both items, because turns can fail if it doesn't. Only then turn the setting on:

```yaml
inference:
  thinking_binding: true
```

In your case, that means fixing the header filtering before you set `inference.thinking_binding`.